Advisor onboarding is one of the skills in Anthropic's Claude for Financial Advisors plugin, where a skill uses information from connected tools to help with a specific task. It does two things: it connects a firm's tools, and it runs the first meeting prep automatically. Anthropic says this helps a new advisor be productive on day one instead of week three.